**Q: When would I actually need the Raw Data Pipe in the Zoom Video SDK?**

You need it when your application must work with individual video frames. The Raw Video Capture example in the partner-built Zoom plugin, in Anthropic's knowledge-work-plugins repository, recommends the Raw Data Pipe for frame-level access and names four uses: AI/ML video processing, custom video effects, recording to custom formats, and video compositing. In each case your code needs the pixel data itself. The pipe delivers every frame as a `YUVRawDataI420` object, whose Y, U and V buffers your program can read. The plugin's Windows example demonstrates the recording case by writing those buffers to a `.yuv` file.